# Reading long memory files in pieces

Memory files can grow over many sessions, and the `view` command of Claude's memory tool has several features for large ones. The tool is client-side, so a handler in the application serves each request; it picks the operation from the `command` field in the `input` of Claude's `tool_use` block, and `view` is one of the commands that it has to support.

The first limit is measured in characters. The tool description given to Claude states that a text view of a file longer than 16,000 characters is truncated. A handler should therefore anticipate that a view of a long file is followed by requests for specific parts. Those requests use the optional `view_range` field, which applies to text files:

```json
{
  "command": "view",
  "path": "/memories/project_log.txt",
  "view_range": [200, -1]
}
```

A pair `[start_line, end_line]` selects those lines. An end value of `-1`, as above, extends the view from `start_line` to the end of the file.

The recommended file output shows line numbers. It opens with `Here's the content of {path} with line numbers:` and then prints each line after a 1-indexed number, right-aligned and space-padded to 6 characters, with a tab as the separator. The second limit is measured in lines: beyond 999,999 of them, the handler should return `File {path} exceeds maximum line limit of 999,999 lines.`

Not every viewed file is text. The same tool description says `view` displays `.jpg`, `.jpeg`, and `.png` images, so image paths can arrive at the handler too.

These formats and messages are recommended rather than enforced. Claude reads the text of the tool result as it comes, and an application with a reason to phrase results differently may do so.